# The Rootly Plugin for Claude: Scope and Specialists

Rootly is a plugin in the Claude plugin marketplace, listed at claude.com/marketplace/plugins/rootly. It brings full-lifecycle incident management into the IDE, the environment where a developer writes code. "Full-lifecycle" refers to four areas: deploy safety, incident response, on-call management and retrospectives. The listing presents the plugin as a way to prevent incidents before deploy, respond in real time and learn from post-mortems, powered by Rootly.

Three of the plugin's components have specialist roles, and each one lines up with a different stage of an incident's life.

Before a release, `deploy-guardian` serves as the deployment safety specialist. Its work covers blast-radius analysis (judging how far the effects of a change could spread), downstream dependency checks and cross-team coordination planning.

Once something has gone wrong in production, `incident-investigator` takes the deeper look. It is described as a deep production-incident investigator that handles root-cause analysis, evidence gathering and remediation planning, going beyond the initial response brief.

After incidents have been handled, `retro-analyst` looks across them. This reliability pattern analyst is meant for retrospectives, for clustering recurring incidents and for recommending systemic improvements.

The plugin also includes two components that are defined by when they run rather than by a role. `SessionStart` runs when a session starts, and `PreToolUse` runs before a tool call.